**Q: Some of my captions probably sound machine-written, and I worry my accounts don't sound like one person. Would Antwork's audit check for either?**

Both are covered, by separate read-only agents in the Antwork social-media plugin for Claude. The `antwork-content` agent owns the Content Quality dimension, which includes AI "tells" in the actual copy along with hook strength, CTA (call to action) presence, hashtag use and character-limit fit. Your second worry falls to `antwork-voice-analyst`, which owns the Voice Consistency dimension of the Antwork audit. One thing it examines is whether each account's posts read as one recognizable author.